**Q: I'm new to building agents, and my web search bot eats tokens like crazy. Why is searching the web so heavy for an AI agent?**

A: Web search is a highly token-intensive task because of how many steps feed text into the model. An agent with basic web search tools has to issue a query, pull the search results into its context, fetch full HTML files from several websites, and then reason over all of that before it can respond. Anthropic, explaining the motivation for dynamic filtering in Claude's web search and web fetch tools in February 2026, pointed to a second problem as well: the context pulled in from search is often irrelevant, and that irrelevant material degrades the quality of the response.